A caterer named Lucía suspects her ingredient suppliers are eating her margin. She wants to see what she earned, what she spent, which bills are on the books and which vendors they belong to. All of this lives in her accounting software.

If that software is QuickBooks Online, the `quickbooks` skill in the Windsor.ai for Finance plugin for Claude fits. The skill analyzes and updates QuickBooks Online through Windsor.ai. It is meant for use when the user asks about QuickBooks income, expenses, profit and loss, invoices, bills, payments, accounts or vendors.

Lucía's questions touch several of those topics: income and expenses for the totals, profit and loss for the margin, and bills and vendors for the supplier detail. The skill isn't limited to analysis, since updating QuickBooks Online is also part of its description.